# Code review: a team launcher for Claude Code

The pull request adds a script that starts the Claude Code CLI and tells users to turn on fullscreen rendering (research preview) afterward.

```bash
# After launch, run /tui fullscreen
export CLAUDE_CODE_DISABLE_ALTERNATE_SCREEN=1
claude --chrome --system-prompt "$TEAM_PROMPT"
```

**Comment 1: the instruction in line 1 will fail.** `/tui fullscreen` works by relaunching Claude Code, and a `--system-prompt` replacement can't be passed to the restarted process. Users will see `Cannot switch renderers in this session` with the reasons, and nothing will switch or be saved. A `--tools` allowlist, `--setting-sources`, or session-only deny or ask rules from a hook or SDK permission update would block it too.

**Comment 2: `--chrome` is not the problem.** A relaunch carries `--chrome` or `--no-chrome`, plus `--agent`, `--agents`, `--append-system-prompt`, `--system-prompt-snapshot`, rules from `--allowed-tools` or `--disallowed-tools`, the permission mode, the effort level, the last `/model` choice, and the on-screen conversation.

**Comment 3: line 2 forces classic at startup.** Claude Code uses the first matching rule to pick a renderer. `CLAUDE_CODE_DISABLE_ALTERNATE_SCREEN=1` or `CLAUDE_CODE_NO_FLICKER=0` comes first and selects classic. `CLAUDE_CODE_NO_FLICKER=1` comes next and selects fullscreen. Both rank above a saved `tui` setting, so remove the export.

**Suggested version.** Start in fullscreen directly so no relaunch is needed:

```bash
CLAUDE_CODE_NO_FLICKER=1 claude --chrome --system-prompt "$TEAM_PROMPT"
```

One exception applies: teammates in screen reader mode still get the classic renderer, except in attached background sessions.